Devon, the operations manager at a robotics startup, has a ticket sitting open: developers want the company's code host tied to their Claude organization, and every attempt has failed. He isn't sure whether to escalate to the GitHub administrators or to someone else.

The startup has zero data retention (ZDR) enabled for Claude Code, and that decides where the ticket goes. Under ZDR, the Claude GitHub App can't be linked to the Claude organization, since Anthropic would need to store the GitHub connection and ZDR doesn't allow it. GitHub administrators can't resolve this by changing roles or app permissions. When an organization in this position needs GitHub linking, it should contact its Anthropic account team to discuss its ZDR configuration. Devon can reassign the ticket to whoever handles that relationship and note that the topic is the ZDR setup.